"Attribution honesty" is a rule in the growth-pulse skill of Anthropic's Small Business plugin. It holds that ad platforms report the conversions they claim, while the CRM reports the leads it received. The two rarely agree, and the gap is not a bug. Claude is told to report both and name the gap rather than pick the flattering number. Mailchimp's attributed revenue falls under the same rule: it is reported as the email channel's own number and never folded into a single blended figure.